JSON helper types are not mixed in with the message classes of the Java SDK for the Claude API. When an example mentions a class whose name begins with `Json`, namely `JsonValue`, `JsonField` or `JsonSchemaLocalValidation`, and omits its imports, the missing prefix is the SDK's core package, `com.anthropic.core`. A single wildcard import brings those three into scope.

```java
import com.anthropic.core.*; // JsonValue, JsonField, JsonSchemaLocalValidation
```